# Reference card: project-related ID prefixes in the Compliance API

Five prefixes turn up when a Claude Enterprise organization reads projects through the Compliance API.

| Prefix | Resource | Field that identifies it |
| --- | --- | --- |
| `claude_proj_` | Classic project | `is_coordinated` is `false` |
| `chan_` | Project in the new projects experience | `is_coordinated` is `true` |
| `claude_file_` | Uploaded file attachment | `type` is `project_file` |
| `claude_proj_file_` | Uploaded file attachment in the new projects experience | `type` is `project_file` |
| `claude_proj_doc_` | Plain-text document attachment | `type` is `project_doc` |

## The two project rows

A classic project is a bundle of chats. The new projects experience works differently: the project is a single ongoing conversation, in which Claude coordinates related work and opens a thread per task. Both kinds share one list and one set of fields in the project endpoints.

Do not classify projects by prefix. Project IDs should be handled as opaque strings, with `is_coordinated` as the test for which kind you have. No translation is needed when passing an ID along, since the chat, file and project endpoints that read a project by ID take either form.

## The three attachment rows

An attachment of type `project_file` is something a member uploaded, for example a spreadsheet, a PDF or an image. Whichever of its two prefixes it carries, Download file content returns its content.

An attachment of type `project_doc` is always `text/plain` and is read with Get project document content. The category also covers documents that started in another format, such as a Word file that claude.ai turned into text when it was added to the project.

These endpoints accept Compliance Access Keys (`sk-ant-api01-...`). An Admin API key (`sk-ant-admin01-...`) gets 403 Forbidden.